A developer on a Mac runs Claude Code with the sandbox on and leaves long tasks going in auto mode. Two things used to bother her. She would come back to find the task waiting on a question about whether a sandboxed command could reach the network. Separately, she had configured `sandbox.network.allowMachLookup` and saw no difference.

Both were addressed in Claude Code 2.1.97 on April 8, 2026. Auto mode and bypass-permissions mode were improved to auto-approve sandbox network access prompts, so in those two modes she is no longer the one who answers them. The release named only those two modes for this change. It also made the `sandbox.network.allowMachLookup` setting take effect on macOS. She checks `claude --version` and updates if it shows something older than 2.1.97.